An account manager at a software platform sees the word `active` next to one of Anthropic's programs on a customer's record. She is about to tell the customer that everything in the program is approved, and she first checks what the word covers.

In the beta User Profiles API of the Claude API, a user profile's status in a program is `BetaUserProfileProgramStatus`, with three values: `active`, `pending` or `rejected`. Each program's own `status` field says what those values mean for that program.

Enterprise Frontier Safeguards is one such program. There, `pending` means Anthropic's decision is awaited, `active` means Anthropic has approved the entity for the program, and `rejected` means Anthropic has declined or has removed the entity. In that program `active` does not mean any one feature is approved, so she should read the feature she needs in `features` before writing back.